An operations lead at an events company adds a secret for her ticketing agent through the Claude Console. The agent's client posts that secret in a form-encoded request, and the vendor answers with an authentication error even though the value was copied correctly.

The cause is a Console default in Claude Managed Agents vaults (beta). An `environment_variable` credential shows the sandbox an opaque placeholder, swapped for the real secret on the way out, and credentials created in the Console enable header injection only. Since her client puts the secret in the request body, the placeholder passes through untouched and the vendor rejects it.

There are two fixes. She can enable body injection in the Console form when creating the credential, or update the existing one with:

```json
{"injection_location": {"body": true}}
```

Updates merge per field, so header injection stays on.